**Splitting the work across teams for a Claude Platform OAuth launch**

A company preparing to bill customers through Claude Platform OAuth (prerelease software that might not suit production use) can divide the setup by what each piece is and where it sits.

| Piece | What it is | Natural owner |
| --- | --- | --- |
| OAuth app | The registration that identifies the product to `auth.claude.com`, with client ID, name, logo, homepage and redirect URIs | Product team |
| Workload Identity Federation entry | The registration of the company's identity provider in the Claude Console, which makes Anthropic accept JWTs signed with the company's keys | Infrastructure team |
| Signing client assertions | Done by the identity provider, which issues short-lived JWTs | Infrastructure team |
| Sending client assertions | Done by the back end, to authenticate the OAuth app | Back-end team |
| Operator service account | The non-human account the back end authenticates as to bill a customer | Back-end team |
| User profiles | One record standing for each customer | Back-end team |

The owners in the last column are a suggestion. The two assertion rows reflect a real boundary: the app does not sign its own assertion, so the back-end team depends on the identity provider for each one.

The OAuth app, the user profiles and the operator service account are all held in the company's own Claude organization, meaning its organization account with Anthropic. Each customer that links for billing brings a second Claude organization, and no team in the table owns it.

Handoff notes that mention an "administrator" should use the product's definition: a member of a Claude organization who has the Admin role or the Billing role. That meaning, like the ones for user profile, connection and identity provider, applies only to Claude Platform OAuth.